**How to Get a First Report from Windsor.ai for YouTube & Video**

These steps go from the Claude marketplace listing for the Windsor.ai for YouTube & Video plugin to a first YouTube report in Claude.

1. **Check the listing.** The developer tier shown for the plugin is "Verified". Plugins with that tier come from developers whose identity Anthropic has verified.

2. **Add the plugin.** The listing has an "Add to Claude" link. Among the included parts is a connector named Windsor Video, which connects to `mcp.windsor.ai`.

3. **Set it up with `video-get-started`.** This component exists to set up the plugin and bring the user to a first answer. Its work includes signing in to the Windsor.ai video MCP server and then either connecting a YouTube channel or following public YouTube channels.

4. **Run a channel report.** Enter this command:

```
/channel-report
```

The result is a YouTube channel report with views, watch time, subscribers gained and lost, and the top videos of the last 30 days.

5. **Compare followed channels.** For public YouTube channels that you follow in Windsor.ai, such as competitors, enter this command:

```
/competitor-channels
```

It compares those channels by subscribers, by total views and by the videos they published recently.

Step 3 matters for step 5, because the comparison covers public channels that you follow in Windsor.ai, and following public channels is one of the tasks that `video-get-started` handles.